Claude Desktop's Model Context Protocol (MCP) logs are the log files that the app writes as an MCP client on macOS, Windows, and Linux. They capture four kinds of information:

* Server connection events
* Configuration issues
* Runtime errors
* Message exchanges

The commands for viewing them target files that match the pattern `mcp*.log` in Claude Desktop's log directory.